**How often the drafted policy gets revisited by default**

Once a year is the review cadence built into the AI governance document that Claude writes for a nonprofit, in the example of a youth mental health organization with 75 staff and 200 volunteers. Claude Academy's "Generate an AI policy" use case calls this provision the annual review schedule. A nonprofit following that use case receives the yearly review with the draft and should then supplement it with conditions that call for updates in between, since AI changes fast.